# Console or API: matching a reporting question to its tool

Claude Managed Agents (beta) exposes session usage both in the Claude Console and through two reporting APIs. The table pairs common questions with the place that answers them.

| You want to know | Go to | Setting |
| --- | --- | --- |
| The organization's usage, sessions included | Console Usage page, `platform.claude.com/spending/api-usage` | None |
| The organization's cost, sessions included | Console Cost page, `platform.claude.com/spending/cost` | None |
| Tokens used by each agent, on screen | Console Usage page | **Group by** set to **Agent** |
| Usage for each agent, in code | Usage and Cost Analytics API | Group by `agent_id` |
| Usage for each session, in code | Usage and Cost Analytics API | Group by `session_id` |
| The account that usage is reported under | Usage report of the legacy Usage and Cost API | Group by `account_id` or `service_account_id` |
| Who started a particular session | Console Sessions page, `platform.claude.com/sessions` | **Created by** column |

One lookup needs care. Some session usage is reported under a service account that Anthropic manages, with an ID of the form `svac_...`. The Admin API's service account endpoints leave this account out of their results, and it is missing from the list of service accounts that you created yourself. Look for it on the Console's Usage page instead. There the **Account** filter offers it by its ID, and grouping by **API key** shows its usage under the label **Managed Agents**.